**PGA – Play Golf: a coach-finding app for Claude**

PGA – Play Golf is an app listed in the plugins directory of the Claude marketplace, where it carries the tagline "Find a golf coach." Its purpose is to connect a golfer with a PGA of America Golf Professional for personalized coaching. The listing names four things that a match takes into account: the golfer's goals, skill level, location and schedule.

Three activities make up the stated use of the app. A golfer can compare what different coaches offer, look at when those coaches are available, and book a lesson at a time that fits the golfer's own schedule. The app therefore covers the path from finding a coach to reserving a lesson, and the coaching itself comes from the professional.

The listing also gives its reason for sending golfers to these particular coaches. It says that a PGA of America Golf Professional brings expertise and on-course insight, and that these help a golfer understand their game more clearly and "improve where it matters most." That statement is the listing's own claim about the value of its coaches.

On the marketplace page, the app is offered through an "Add to Claude" link.